**Q: One line in our Claude prompt says "be brief", another says "explain thoroughly", and a third repeats the first. `prompt-audit` flagged them. Safe to delete and log the speedup?**

Those are the kinds of problems `/claude-api prompt-audit` exists to catch: instructions that conflict, instructions stated more than once, and instructions that have become dated. Being flagged doesn't make the deletion a proven improvement, though.

In Claude API latency work, each audit edit is a proposal until two results exist for your workload: the project's eval shows quality held, and a measurement shows the wait dropped. No change is treated as unable to alter answers before the eval confirms it. Without an eval, shipping the edit is your decision, and it carries the label "quality not checked".